**Worked example: a monthly moderation bill on Claude Haiku 5.5**

*Problem.* A social platform wants Claude to screen every text post. It gets 1 billion posts per month, at 100 characters per post. What would Claude Haiku 5.5 cost, and how does that compare with Claude Opus 5 or Claude Opus 4.8?

*Step 1, input volume.* Multiply posts by length to get 100B characters. Assume one token for every 3.5 characters, which gives roughly 28.6B input tokens, or 28,600 MTok, where one MTok is a million tokens.

*Step 2, output volume.* Assume that 3% of messages are flagged, which is 30 million messages. At 50 output tokens apiece, the total is 1.5B tokens, or 1,500 MTok.

*Step 3, Claude Haiku 5.5.* Input costs 28,600 × $0.10 = $2,860. Output costs 1,500 × $0.50 = $750. Together they make $3,610 USD a month.

*Step 4, the Opus models.* Claude Opus 5 and Claude Opus 4.8 are both priced in this estimate at $5.00/MTok for input and $25.00/MTok for output. Input comes to $143,000 and output to $37,500, so either model totals $180,500 USD a month.

*Step 5, caveats.* These are Anthropic's estimates, and real spending might differ. They are based on a batch processing prompt for content moderation. The output side also has room to shrink. The moderation response that Claude is asked to return includes an `explanation` field, which holds the reason a message was judged unsafe. Dropping that field from the requested response cuts output tokens further.